The `delta` object of a `message_delta` event is where a streamed Claude Messages API response puts its stop reason. At the close of an example `claude-opus-5` tool call, the event reads:

```json
{"type":"message_delta","delta":{"stop_reason":"tool_use","stop_sequence":null},"usage":{"output_tokens":89}}
```

`stop_reason` and `stop_sequence` are nested in `delta`. The `usage` object is not: it sits beside `delta` at the top level of the event and reports 89 output tokens here. Tool calls should run only when the stop reason is `tool_use`.